Which artifact a file came from, which version the member had been served at the moment of sending, what format the file had and how large it was: Anthropic's Compliance API feed (`GET /v1/compliance/activities`) answers all four when a member sends a Claude artifact export to a partner application. The answers are, in order, `claude_artifact_id`, `claude_artifact_version_id`, `mime_type` (a value such as `text/html`) and `size_bytes` (counted in bytes). They belong to the `claude_artifact_sent_to_partner` activity.